**Four assumptions that don't carry over to Claude Fable 5.2**

**"A line in the prompt can switch thinking off."** Claude Fable 5.1 usually complied with wording such as "answer directly without deliberating." Claude Fable 5.2 keeps thinking despite that line when effort is `medium` or above. Effort is the level that sets how much the model thinks. Delete the line and choose a lower effort level.

**"Showing the model its token budget is harmless."** Some harnesses write a task's token budget and the remaining amount into the prompt. How large that number is affects how much Claude Fable 5.2 spends. On coding tasks at `high` and `xhigh` effort, Anthropic found that taking a large budget out reduced cost while performance stayed equivalent, so run your tasks without it and compare. The result covers prompt text only. Task budgets, a beta API feature, were outside that testing.

**"Tighter style rules give cleaner writing."** Claude Fable 5.2 sticks closely to style rules. A strict cap like "one instruction per sentence, in 20 words or fewer" can turn its prose choppy. Clear out obsolete rules before adding Anthropic's "Communicating clearly" system prompt text, which is meant for final reports and handoffs.

**"Both APIs treat edited history alike."** Editing earlier history between requests invalidates the Claude Fable 5.2 thinking blocks that follow the edit. The Message Batches API discards those blocks, but the Messages API by default refuses the request. To get discarding on the Messages API, set `thinking.block_binding.prefix_mismatch_behavior` to `"drop_block"`, a beta option that uses the `thinking-binding-controls-2026-08-01` header. Check output token counts on your own workload before depending on it.